**A flat backdrop and a familiar layout**

Suppose a generated portfolio site sits on one solid color and arranges its components exactly as expected. Three techniques can add depth behind the content: layering CSS gradients, adding geometric patterns, or using contextual effects that suit the overall aesthetic. Predictable layouts, predictable component patterns and cookie-cutter design should go, and themes (light or dark), fonts and aesthetics should change between designs. Anthropic bundles these instructions into `<frontend_aesthetics>`, a sample system prompt presented with its frontend advice for Claude Opus 4.5 and Claude Opus 4.6.